**`relay authenticated` is showing up, but so is a line with `at capacity`. Pass or fail?**

That output doesn't pass. The connection check for a Helm-deployed MCP tunnel in Claude Enterprise has three conditions, and all of them must hold:

1. Each gateway pod shows `2/2` under `READY` in `kubectl -n mcp-tunnel get pods -l app.kubernetes.io/component=gateway`.
2. The `relay authenticated` lines in the `tunnel-client` log list your route names.
3. No `at capacity` line appears in that log.

You're missing the third, so look up your case in the guidance for checking an MCP tunnel. Once all three hold, you still need a real tool call through a connector, because the connection check doesn't prove that the domain or the certificate is right.